While building an onboarding form for a reseller's customers, Tomasz adds a dropdown for how his platform established a policy statement about each customer. He copied three choices from data he had read back from the Claude API, and a reviewer questions the third.

The reviewer is right. In the beta User Profiles API, the type for a policy attestation that a platform wants to record is `BetaUserProfilePolicyAttestationParams`. It carries the attestation and how the platform established it, and it is discriminated by `type` with only two values, `list` or `policy`. It is the union of `BetaUserProfilePolicyAttestationListMatch` and `BetaUserProfilePolicyAttestationDefinition`.

Tomasz's third choice, `unspecified`, belongs to `BetaUserProfilePolicyAttestation`, the type for an attestation already recorded. It is absent from the type used for recording, so his dropdown should offer `list` and `policy` only.